**Q: My CA certificate expires in about 60 days. It's still valid today, so is it fine for a Claude Enterprise MCP tunnel?**

That depends on the certificate option you use. Every certificate authority (CA) certificate that you bring to an MCP tunnel in Claude Enterprise must be within its validity period, and yours passes that test today.

The **Your own CA** option adds a second condition: more than 90 days of validity must remain. A CA with 60 days left doesn't meet it. The 90-day condition applies only to **Your own CA**, so it doesn't apply under the **Your own server certificate** option, where the validity requirement for the CA is that it's within its validity period.